The email-sequence skill in Anthropic's Marketing plugin changes its output when an email marketing tool such as Klaviyo, Mailchimp or Customer.io is connected. In that case it tells Claude to explain how to set the sequence up as a flow or automation in the platform, to note platform-specific features worth using (for example smart send time, conditional splits and A/B testing), and to map the sequence's branching logic to the concepts of the platform's visual flow builder.